voyage-code-2 is a model from Voyage AI. The evaluation in the Claude Cookbook guide "Retrieval augmented generation" (July 2, 2024) credited it with a 17% performance improvement and with state-of-the-art results on general-purpose corpora. Voyage AI is a separate entity from Anthropic, so the phrase "Anthropic's Voyage AI" is an error.